**List Service Accounts endpoint (Claude API)**

List Service Accounts is the Claude API endpoint at `GET /v1/organizations/service_accounts`. It returns the service accounts that belong to the caller's organization. The request uses the HTTP GET method and must be authenticated with an OAuth access token that has the `org:admin` scope, because Admin API keys are not accepted here. Results come back in pages, with the most recently created service accounts at the top.

```
GET /v1/organizations/service_accounts
```